The heartbeat in Zoom RTMS begins on the server side. A client that receives message type 12 has been pinged, and it answers with message type 13, the pong. In the `RTMS_MESSAGE_TYPE` enum, as documented by the RTMS skill of the partner-built Zoom plugin for Claude, the server's ping is named `KEEP_ALIVE_REQ` and the client's pong is named `KEEP_ALIVE_RESP`.